**Q: Our team wants Claude's reasoning feature in plain API calls and also in hosted agents. On which platforms do we get both?**

Three platforms offer thinking, Claude's reasoning before it answers, through both the Messages API and Managed Agents:

- Claude API
- Claude Platform on AWS
- Claude Models on Google Cloud (Anthropic managed)

On each of them, thinking is available for all models in both products. Watch the Google Cloud name, because there are two offerings, and the one in this group is Anthropic managed.

The two products handle the feature differently. The Messages API has thinking on by default and takes a `thinking` field in the request. Managed Agents keeps thinking always on and sets the configuration for you, with no `thinking` field on the agent.